**How to look up a service account with `anthropic_service_account`**

The Anthropic Terraform provider, currently in public beta, includes a data source for reading a service account, which is a named non-human identity within the caller's Anthropic organization.

**1. Install the provider.** Use `source = "anthropics/anthropic"` in the configuration and run `terraform init`, which installs the provider from the Terraform Registry. That address is the only official one.

**2. Pass the ID.** The data source has a single required argument, `service_account_id`, a string holding the ID of the service account. In this example, the label `example` and the variable are the configuration author's own choices.

```hcl
variable "service_account_id" {
  type = string
}

data "anthropic_service_account" "example" {
  service_account_id = var.service_account_id
}

output "service_account_name" {
  value = data.anthropic_service_account.example.name
}
```

**3. Read the descriptive attributes.** Every attribute other than `service_account_id` is a read-only string. `id` returns the ID of the service account, `name` returns the slug identifier that an admin chose for it, and `description` returns an optional free-text description.

**4. Check the account's age and state.** `created_at` records when the service account was created, and `updated_at` records when it was last updated. Whether the account is archived shows in `archived_at`: if that attribute is set, the service account is archived.

Because the data source's schema has only one argument, the lookup is by ID. `name` and `description` are values that come back from the lookup and cannot be supplied as inputs.